**I've written PHP for years and want to try the php-lsp plugin with Claude Code. What do I need to put on my machine for the language server, and does it matter that I usually reach for yarn over npm?**

You need Intelephense, the PHP language server that php-lsp relies on, and either package manager can install it. In both cases the install is global. With npm, run:

```bash
npm install -g intelephense
```

Since you prefer yarn, the equivalent is:

```bash
yarn global add intelephense
```

After installing, make sure `intelephense` is on your `PATH` and the php-lsp plugin is enabled. Claude Code can then use go-to-definition, find references, hover information, and diagnostics in your PHP files.